The **Test users** list of a Sign in with Claude app (beta) names the people who can sign in during testing, and it matches each entry against the Claude account's email address exactly. Letter case is the one exception, so `Name@example.com` matches `name@example.com`. A plus suffix isn't ignored: `name+test@example.com` and `name@example.com` count as two different addresses.